**Decision guide for Claude Code administrators: controls from 2.1.118 and 2.1.119**

**If no update should happen at all,** use the `DISABLE_UPDATES` environment variable, added in Claude Code 2.1.118. It completely blocks every update path, a manually typed `claude update` included. This makes it stricter than `DISABLE_AUTOUPDATER`.

**If developers run Claude Code in WSL on Windows machines** and the Windows-side managed settings should apply there too, use the policy key `wslInheritsWindowsSettings`. WSL has been able to inherit those settings through this key since 2.1.118.

**If you want your own auto mode rules without losing the built-in ones,** include `"$defaults"` in the list you are customizing. This works from 2.1.118 for three settings: `autoMode.allow`, `autoMode.soft_deny` and `autoMode.environment`. With `"$defaults"` present, custom rules sit alongside the built-in list instead of replacing it.

**If you block plugin marketplaces by pattern,** check the installed version. A security fix in 2.1.119 made `blockedMarketplaces` correctly enforce `hostPattern` and `pathPattern` entries. A related plugin change in that release affects which versions get installed: a plugin pinned by another plugin's version constraint auto-updates to the highest satisfying git tag.

**If your organization uses Vertex AI and wants tool search,** it has to opt in with `ENABLE_TOOL_SEARCH`. Version 2.1.119 turned tool search off by default on Vertex AI in order to avoid an unsupported beta header error.